# How to add a template to the claim-chart element library

The element template library of the claim-chart skill, in the litigation-legal plugin of Anthropic's claude-for-legal repository, is not exhaustive. It sets three steps for a cause of action or defense that it does not yet cover.

1. Map the elements from the controlling pattern instruction, statute or Restatement.
2. Add the template to the library with a citation if it is likely to recur across matters.
3. Note the jurisdiction caveat, which says where the elements vary and gives one representative alternative formulation.

Existing entries show what citations and caveats look like. The trademark infringement template for Lanham Act § 32 / § 43(a) cites 15 U.S.C. §§ 1114, 1125(a). It then lists ownership of a valid, protectable mark, the defendant's use in commerce of a similar mark, and likelihood of confusion among relevant consumers. A note on the first element says registration aids the claim but § 43(a) does not require it. The caveat reports that the multi-factor confusion test differs by circuit (Sleekcraft, Polaroid, du Pont, etc.) and sends patent infringement to the skill's patent mode.

The comparative fault / contributory negligence template shows a caveat about a defense's effect. Its elements are the plaintiff's own negligence, proximate cause of the plaintiff's own injury, and apportionment of fault in comparative regimes. The caveat separates pure comparative, modified comparative (50% or 51% bar) and pure contributory regimes. Under the last, followed in Alabama, Maryland, North Carolina, Virginia and D.C., the defense is a complete bar.

A template remains a baseline after it is added. In the library's words, "The controlling pattern instruction or statute always controls."